`amazon-ads-amc-measurement` is a skill in the Amazon Ads Optimizer – Automations.app plugin, found in the Claude marketplace on claude.com. The "amc" in its name corresponds to Amazon Marketing Cloud. The plugin's listing says the skill designs privacy-safe measurement briefs for Amazon Marketing Cloud, and it names two inputs for that work: authorized aggregate outputs and known datasets.